A market researcher tells her administrator, Theo, that Claude won't look things up online in Claude Cowork. Theo loosens the setting that controls what Claude can reach over the network, asks her to try again, and nothing changes.

He adjusted the wrong control. The network egress setting controls what Claude Cowork can reach when running code, and the organization's network and data policies should drive it. It does not govern web search, the capability that lets Claude search the web in Chat and Claude Cowork.

Web search has its own switch, which Owners turn on or off in Organization settings > Capabilities. Users on a custom role also need a role that grants web search. Theo asks an Owner to check the switch, confirms that the researcher's custom role grants the capability, and restores the egress setting.